Whether a review grid goes to Excel or Google Sheets, quotes stay untruncated, no confidence percentages appear, and cells in the data region are never merged. The workbook also always includes `_schema` (column definitions) and `_summary` (counts, flagged columns, verification reminder). These constraints are the same across both output specs of the tabular-review skill, which belongs to the corporate-legal plugin in Anthropic's claude-for-legal GitHub repository.